With `bundle_attachment_not_supported`, the Claude Tag API reports that a Bundle has an attachment that the API doesn't support editing. The status is `400`, and the refusal applies even when the request would change nothing. Deleting the Bundle's credentials still works through the API. Every other change has to be made in claude.ai. This API is in beta and open to Claude Enterprise organizations only.